Buried in a C# ticketing system for a cinema chain is a hand-maintained list of Claude models that are "allowed to summarize chats." Someone has to remember to edit it whenever the team tries another model.

The list guards on-demand compaction, the Claude API beta in which a request with the `compaction` parameter returns a summary of the conversation in place of a reply. The chosen model must support the feature, and the platform can report that itself. The app calls the Models API with the `compact-2026-09-04` beta header and reads the model's compaction capability.

The field is `capabilities.compaction`. In C#, as in Go, it is spelled `Capabilities.Compaction`. The ticketing system can read it for whichever model is configured and send compaction requests only when the model supports them, which makes the manual list unnecessary.